A growth marketer at a subscription reading service doubts that a short summary at the top of a page changes whether visitors pay. She asks for a number from someone who tried it.

Scribd reported one after adding Claude-generated descriptions to its document pages. Steve Neola, Senior Director of Product at Scribd, said in Anthropic's case study: “We saw a 7% increase in the users who are viewing it that ultimately come to the site and then sign up and become subscribers.” He also explained why he thinks it works: “Having the content right there at first glance gives the user more context about the particular document versus having to read through the whole thing.” The 7% figure is Scribd's own result, and it refers to content viewers who went on to sign up and subscribe.